HTTP status 200 is what the Claude Messages API returns when the web search tool runs into an error, such as a rate limit. The request counts as successful, and the failure is written into the response body, inside the `web_search_tool_result` block that would otherwise carry the results:

```json
{
  "type": "web_search_tool_result",
  "tool_use_id": "srvtoolu_a93jad",
  "content": {
    "type": "web_search_tool_result_error",
    "error_code": "too_many_requests"
  }
}
```

A different rule applies when an administrator has disabled web search for the organization in the Claude Console. That request fails with a 400 `invalid_request_error` saying web search is not enabled.